Out of habit from years of `package.json` files, Aisha put her repository's git address where the npm package name goes in her Claude Code marketplace entry. The install failed immediately, with a message naming that value and the reason.

Claude Code checks the `package` value of an `npm` plugin source before it fetches anything. A git address, a folder or `file:` path, and an `npm:` alias are among the values it refuses. Each has a replacement in `marketplace.json`:

* For a git repository, use a `github`, `url`, or `git-subdir` source.
* For a folder in the marketplace, use a relative path such as `"./plugins/formatter"`.
* For an alias, write the package's own name.

Aisha's code is on GitHub, so her entry becomes:

```json
{
  "name": "formatter",
  "source": {
    "source": "github",
    "repo": "your-org/formatter",
    "ref": "v2.0.0"
  }
}
```